**Q: Disk is nearly full. Is Free up space in Claude Desktop's Settings safe for the files in my Cowork project threads?**

Copy the files you need first, because **Free up space** deletes threads. In most cases it first keeps their files with the project, and it leaves a thread alone if its files can't be kept just then. However, it doesn't tell you if some files were left out. While the project coordinator is off or can't run, for example because your organization has turned projects off, it deletes the files with the thread. Cowork projects have threads in organizations that deploy Claude Desktop with their own model provider and have turned on the project coordinator.